A veterinary clinic's triage-note summarizer worked until its Java backend was pointed at Claude Opus 5.6. Now every call to the Claude API comes back as a 400 error, although the prompt is unchanged. The request still reserves a fixed amount of reasoning through `budgetTokens`, the Java and PHP spelling of `budget_tokens` (C# and Go use `BudgetTokens`).

That field belongs to extended thinking, where the developer sets the thinking budget. Claude 4.7 and later models do not accept it, and the API answers with a 400 error whenever it is sent to them.

The repair is adaptive thinking, in which Claude determines when and how much to think. The developer sets `thinking` to `{type: "adaptive"}` and deletes the budget entirely. Thinking depth is then guided through `outputConfig.effort` in Java.